Marisol wrote a small local MCP server that indexes her design studio's font folders, and she has been emailing colleagues a folder of scripts with a page of setup notes. Half of them give up before it runs.

An MCP Bundle fits this job. An MCP Bundle, or MCPB, is a zip archive with the file extension `.mcpb`. It contains a local MCP server and a `manifest.json`, the required metadata that describes what the bundle does and how to run it. Claude Desktop installs the file as a desktop extension in a single click, the same way a browser installs an extension. Marisol generates the manifest with `mcpb init`, packs it with her server using `mcpb pack`, and sends colleagues one `.mcpb` file to install in Claude Desktop in place of the setup notes.